On Google Cloud, who manages the offering decides how many APIs list thinking between tool calls. Claude Models on Google Cloud (Anthropic managed) shows interleaved thinking for two APIs, whereas Claude Models on Google Cloud (Google managed) shows it only for the Messages API. Both hosting options of Microsoft Foundry, on Anthropic and on Azure, are likewise limited to the Messages API. The API missing from those three lists is Managed Agents.